# Rejected and Recommended Credentials for AI Agents

Phase 6 of the implementation workflow in Anthropic's guide "Zero Trust for AI Agents" is about protecting agent credentials. Its starting point is a distinct identity for each agent, cryptographically authenticated and hardware-rooted wherever possible, which contains the blast radius (the extent of what can go wrong) when a credential is stolen. The guide's positions on credentials, across this phase and the tool access phase before it, compare as follows.

| Situation | What falls short | What the guide recommends |
|---|---|---|
| Authenticating to tools | Static API keys, not acceptable even at the guide's Foundation level | Certificate-based authentication on an API interface, or short-lived tokens bound to the calling agent's identity |
| Baseline agent credentials | Long-lived secrets | Credentials issued by an identity provider, expiring in minutes rather than days, with automated refresh |
| Production systems and sensitive internal tools | Credential material that can be exported from a compromised host | Credentials bound to attested hardware, for calls between services and for human-to-service calls |
| Human authentication | SMS-based codes, which miss the Foundation bar | Phishing-resistant 2FA (FIDO2 or passkeys) as the default |

Static API keys, embedded credentials and shared service-account passwords are, in the guide's account, among the first things an attacker with model-assisted code analysis will find. Its instruction is: "Treat them as already-compromised."

Two routes lead to short-lived credentials. Where resources permit, a Certificate Authority enrolls agents, issues short-lived certificates and maintains Certificate Revocation Lists or OCSP responders for real-time validation. Organizations that lack PKI expertise can turn to cloud-native managed identity services and secret management platforms like HashiCorp Vault, which supply automated rotation and centralized revocation without the overhead of running a certificate authority.